**"We are building an agent. What do we build it on?"**

Teams planning an agent on Claude Platform face an early choice of surface, meaning which part of the platform the code will target. Two questions settle most of it. Is the project really an agent? Does the platform the team uses carry the feature? When both answers are yes, the starting assumption is Claude Managed Agents, currently a beta product. When the platform lacks it, that default cannot be used there.